Cabin crew at an international airline ask a Claude-based assistant about service procedures in Portuguese, Japanese, or English, and it must pull the right handbook passage first. The team cares about finding the correct passage above all, and its index was built with Voyage AI's `voyage-3-large`.

Retrieval here depends on text embeddings, vectors that capture meaning. Anthropic supplies no embedding model, and among the text models from Voyage AI by MongoDB, `voyage-4-large` has the best general-purpose and multilingual retrieval quality. `voyage-3-large` is its previous generation.

The two share their limits. Each has a 32,000-token context length and outputs 1024 dimensions by default, with 256, 512, and 2048 available as well. Using the `voyageai` Python package with `VOYAGE_API_KEY` set:

```python
import voyageai

vo = voyageai.Client()
texts = ["Secure the galley carts before descent."]
result = vo.embed(texts, model="voyage-4-large", input_type="document")
```